For @Claude in Slack to reach the same tools in every channel and every session, a workspace admin sets up the connections a single time, under Claude's own identity. Where a tool was left unconnected, Claude works instead from material that people in the conversation paste, export, or link. The README of Anthropic's claude-tag-oncall plugin calls these admin-created connections agent connectors and names them as the origin of Claude's tool access.